Pagination code written for chats or the Activity Feed, which relies on `first_id` and `last_id` cursors, doesn't carry over to projects in the Compliance API for Claude Enterprise. A loop that quits when it receives fewer than `limit` entries is also unsafe there, since short and even empty pages can arrive while `has_more` is still `true`. The correct loop over project lists and project attachment lists runs until `has_more` turns `false`, and each request sends, as its `page` query parameter, the opaque token that the prior response returned in `next_page`.